Knowing how many tokens a multi-step Skills workflow consumed means summing the usage reported by each response from Claude. The Claude Cookbook's financial applications notebook (October 15, 2025) does this in Python: it calls its `create_skills_message` helper with `show_token_usage=False`, reads the input and output counts from each response's `usage` object, and accumulates them in a dictionary initialized as `pipeline_tokens = {"input": 0, "output": 0}`. After the PowerPoint step, the update reads:

```python
pipeline_tokens["input"] += ppt_response.usage.input_tokens
pipeline_tokens["output"] += ppt_response.usage.output_tokens
```